Thousands of equipment manuals sit on a shared drive at the factory where Olga maintains internal software. Technicians ask her for a helper that answers questions from them. So far she finds the likely pages herself and pastes them into each request to Claude.

The topic she needs is retrieval augmented generation (RAG), and the Claude Academy course "Building with the Claude API" teaches it in the module "RAG and Agentic Search". The module has seven lessons, in this order:

- Introducing Retrieval Augmented Generation
- Text chunking strategies
- Text embeddings
- The full RAG flow
- Implementing the RAG flow
- BM25 lexical search
- A Multi-Index RAG pipeline

Olga can follow them from the introduction through chunking and embeddings to an implementation of the full flow, then study BM25 lexical search and the multi-index pipeline. The module comes after "Tool use with Claude" and before "Features of Claude".